**Worked example: fixing the media formats of a Zoom meeting bot**

Suppose a Windows bot built on the Zoom Meeting SDK streams video as a virtual camera and audio as a virtual microphone. The picture has the wrong colors and the sound glitches. The Zoom plugin's "Send Raw Data (Virtual Camera & Microphone)" guide has an entry for each symptom.

**The picture.** The guide traces wrong colors to BGR data (blue, green, red) being sent where YUV is needed, and it says to convert to YUV420. The bot's developer decides to compute the components by hand, using the guide's formulas for red (R), green (G) and blue (B) values:

```cpp
// Y = 0.299*R + 0.587*G + 0.114*B
// U = -0.169*R - 0.331*G + 0.500*B + 128
// V = 0.500*R - 0.419*G - 0.081*B + 128
```

For a pixel with R = 200, G = 100 and B = 50, the arithmetic runs as follows:

- Y is 59.8 + 58.7 + 5.7, which equals 124.2.
- U is -33.8 - 33.1 + 25 + 128, which equals 86.1.
- V is 100 - 41.9 - 4.05 + 128, which equals 182.05.

A gray pixel makes a quick check. With R, G and B all at 100, Y comes to 100 while U and V both come to 128.

**The sound.** Audio glitches have a different origin. The guide names a wrong sample rate as the cause and 48000 Hz as the rate to use, so the developer supplies the virtual microphone's audio at 48000 Hz.